A support assistant built on the Claude API formats a fresh request ID into its system prompt on each call, and its prompt cache reads drop to zero. Timestamps and other per-request values typically cause the same problem. Such a value belongs in the outgoing `user` message, while the system prompt stays a byte-stable constant. With cache diagnostics enabled through the request's `diagnostics` object, the API flags the differing `system` parameter by setting `cache_miss_reason.type` to `system_changed`.